**House rules for an agent codebase that targets Claude Fable 5.2**

A team can adopt these contribution rules for code that calls Claude Fable 5.2 (`claude-fable-5-2`) on the Claude API. Each rule comes with its reason.

**Rule 1: Never force a tool call.**
Do not set `tool_choice` to the type `any` or the type `tool`. These two types are forced tool use, and Claude Fable 5.2 returns a 400 error for each of them.

**Rule 2: Treat earlier turns as fixed.**
Avoid features that reword, correct or otherwise edit past turns of a running conversation. Under preserved thinking, editing earlier turns invalidates thinking blocks, the blocks that hold the model's thinking. A contributor who proposes a history-editing feature must account for that effect in the pull request.

**Rule 3: Give every workload its own effort level.**
The effort parameter governs how deeply Claude Fable 5.2 thinks, and it is also the control for latency and cost. One global value does not fit that design, since the level should be chosen for each workload. A new job states its level explicitly or notes that it accepts `high`, the default for this model on the Claude API.

**Rule 4: Check prompts against the model's own guide.**
Claude Fable 5.2 has behavioral differences and prompting patterns of its own. Anthropic collects them in "Prompting Claude Fable 5.2." Anyone who brings in a prompt written for another model reviews it against that guide before merging.